Whether a message typed in Claude Desktop opens a Claude Cowork session or a chat can depend on the device rather than on a choice the user makes first. Devices able to run Cowork get a Cowork session governed by the user's own Cowork settings, while devices that cannot run it get a chat. This is how messages are handled under unified Claude, which combines chat and Cowork in one message box.